A QA tester is writing fake data for tests of a tool that displays access roles. His placeholders are `123` for the identifier and `yesterday` for the dates, and he suspects real answers look nothing like that.

The tool calls Get RBAC Role, the beta Claude API endpoint `GET /v1/organizations/rbac_roles/{rbac_role_id}`, which returns one role-based access control (RBAC) role and is available to Claude Enterprise organizations only. Its example response gives him realistic values. The role ID there begins with `rbac_role_`, and `created_at` and `updated_at` are timestamps. An excerpt of those three fields:

```json
{
  "id": "rbac_role_016J8xVtKpDq3Wy9ZmN2hR4s",
  "created_at": "2024-10-30T23:58:27.427722Z",
  "updated_at": "2024-10-30T23:58:27.427722Z"
}
```

He replaces `123` with a string like that ID and `yesterday` with a timestamp written like `2024-10-30T23:58:27.427722Z`.